**What shape does an MCP tool result have in the TypeScript Agent SDK? Can a tool send back JSON and an image together?**

Yes, it can. The type is `CallToolResult`, which comes from `@modelcontextprotocol/sdk/types.js`:

```typescript
type CallToolResult = {
  content: Array<{
    type: "text" | "image" | "audio" | "resource" | "resource_link";
    // Additional fields vary by type
  }>;
  structuredContent?: Record<string, unknown>;
  isError?: boolean;
};
```

Only `content` is required. It is an array of blocks, and each block is text, an image, audio, a resource or a resource link, with further fields that depend on the type. The optional `structuredContent` field holds a JSON object, and you can return it alongside `content` even when `content` includes image blocks. The optional `isError` field is a boolean.